A bootcamp instructor was preparing a demonstration of Anthropic's sample plugin for Claude Code. She needed to tell students which parts they start by typing something and which parts start without being called.

The usage notes in the README of the example-plugin, from the claude-plugins-official repository, separate the two. The example slash command is the one part a person runs directly:

```
/example-command [args]
```

The other two parts have no command listed. The example skill activates based on task context, and so does the example MCP server, the external tool integration that the plugin configures through the Model Context Protocol. For her lesson, she planned to type `/example-command` with its arguments in front of the class, and to explain that the skill and the MCP server depend on the context of the task.